An engineer at a factory equipment vendor builds an assistant that explains and edits machine control scripts. The scripts use an obscure language that few programmers have seen. With Claude Fable 5.1, some routine requests, such as tidying a loop that moves a conveyor, come back with `stop_reason: "refusal"`.

This stop reason means Claude Fable 5.1's safety classifiers blocked the request. A block on harmless work is called a false positive, and lesser-known programming languages are among the situations that make one more likely on this model.

The mitigation is context. Tell the model what the language is and how it works, instead of sending bare code. One way to do so is to give the model access to the language's documentation. For the factory assistant, that means making the scripting language's reference manual available to Claude Fable 5.1 along with the script it has been asked to change.